A finance lead is reviewing a request to buy sales research software. She asks the obvious question: how long does this work take a person, and what does it involve?

Ves Stoyanov, Head of AI at Tome, gave an estimate in Anthropic's case study on Tome's Claude-powered sales assistant. He listed three things to understand: "We need to understand the owners' strategic priorities and initiatives, how our product relates to them, and the usual approaches to potential clients." He then described the cost: "But you can imagine that this is a process that takes in the order of a few hours if you have to do it manually, in the depth that you would go for your important clients." His figure of a few hours applies to manual work at the depth reserved for important clients.